When no patch is available, a team needs mitigations it has already chosen and can apply within hours: turning off a feature, restricting access, or taking a system offline. Vendors should be asked how fast they deliver fixes, and their answer should go into the contract. Michael Moore of Anthropic gives this advice in "Seven security projects for defenders to start now" (December 18, 2026), pointing to a 2025 statistic: for nearly 29% of vulnerabilities first known to be exploited that year, attacks came on or before the CVE's publication day, according to VulnCheck.